**Connection (Claude Platform OAuth linked billing)**

A connection is the record that ties a customer's Claude organization to one of an app's user profiles in Claude Platform OAuth linked billing, which is in beta. It is limited on both sides. A customer's organization can have only one connection to a given app at a time, and each of the app's user profiles can also have only one. An attempt that conflicts with either limit returns the error `user_profile_already_linked`.